A music-licensing catalog is moving its Claude Opus 5.6 calls from Amazon Bedrock to Claude Platform on AWS. Seeing AWS in both, the migration lead copies the old note on where stored requests live into the new plan.

That note needs rewriting. Claude Opus 5.6 is a Covered Model, so it requires 30-day data retention on every platform unless the organization qualifies to use it with zero data retention. Who holds the retained data differs:

* **Claude API, including Claude Platform on AWS:** Anthropic handles it.
* **Amazon Bedrock and Google Cloud's Agent Platform:** it stays within the cloud provider's environment, and each platform's own documentation gives the enablement steps.

After the move, Anthropic handles the catalog's retained data. The same split applies to the other Covered Models: Claude Fable and Claude Mythos 5, 5.1 and 5.2.